A raw `/`, `?` or `#` in a URL's user name or password ends the host: `http://user:123/rest@host` reads as host `user` and port 123. Encode those characters as `%2F`, `%3F` and `%23`. An `@` following the host must become `%40`, because in `http://host/@tenant` the host cannot be told from such a user name. The Claude Managed Agents dispatcher `cma-dispatcher` enforces this on `ANTHROPIC_BASE_URL`. Its `serve` and `preflight` subcommands reject a value with no host, or with `@` after `/`, `?` or `#`, ahead of any request and without displaying it.